**Posting an inline review comment right away**

An inline comment from Claude Code Action, the GitHub action that runs Claude Code on pull requests and issues, can appear on the pull request at once instead of waiting in a buffer until the session is over. What decides this is one value in the call to the `mcp__github_inline_comment__create_inline_comment` tool: passing `confirmed: true` posts the comment immediately. A workflow author requests it with a line in the `prompt` input, such as this one:

```text
Use `mcp__github_inline_comment__create_inline_comment` (with `confirmed: true`) to highlight specific code issues.
```